**Block the request: the fail-closed setting for Inference hooks**

**Block the request**, chosen under **Failure handling** > **Mode** in Claude Enterprise Inference hooks, stops inference or refuses a file when the AI security server can't deliver a verdict. Its counterpart, **Allow the request**, fails open: the request reaches the model uninspected, and a file proceeds. Files have two exceptions. Some failures refuse a file under either setting, even with file checks (beta) off. And if Anthropic can't read whether the organization may use Inference hooks, a file proceeds unchecked under **Block the request**, with the organization's size limit not applied.